Before a live coding demo, developer advocate Simone wants Claude Code to keep answering even if her main model is overloaded. She would also like a standing safety net for ordinary workdays.

A fallback model chain, an ordered list of models to try when the primary fails, serves both needs. For the demo session alone, she passes a comma-separated list:

```bash
claude --fallback-model sonnet,haiku
```

To persist a chain across sessions, she sets `fallbackModel` in settings as an array:

```json
{
  "fallbackModel": ["claude-sonnet-5", "claude-haiku-5-5"]
}
```

The `--fallback-model` flag takes precedence over the `fallbackModel` setting, so the demo chain wins for that session. Each entry accepts a model name or an alias, and `"default"` expands to the default model. Chains are capped at three models after duplicate removal, and rate-limit or transport errors don't trigger a switch.